**Timeline: at what moment does a Linked billing customer become billable?**

Linking takes a handful of steps, and billing becomes possible only after the last of them. Linked billing is the Claude Platform OAuth feature, currently in beta and subject to change, through which a customer's Claude organization pays for Claude usage in a developer's product. The steps follow the OAuth authorization code flow with PKCE and pass among three parties: the customer's browser, the product's back end, and `auth.claude.com`.

| Step | Acting party | Event | Billable yet? |
|---|---|---|---|
| 1 | Browser | Sends the click on "Link your Claude organization" to the back end | No |
| 2 | Back end | Redirects the browser to Claude's approval page | No |
| 3 | Browser | The person signs in to `auth.claude.com` and approves the app | No |
| 4 | `auth.claude.com` | Redirects the browser back with a one-time code | No |
| 5 | Browser | Delivers the code to the back end | No |
| 6 | Back end | Exchanges the code with `auth.claude.com` | Yes, once complete |

Step 3 is where a person makes the decision. The approval page presents three things about the developer's OAuth app: the name, the logo, and what the app asks for. Approval takes the Admin or Billing role in the customer's organization.

Notice that `auth.claude.com` appears twice, in different jobs. It faces the browser when it hosts the approval page, and it faces the back end when it handles the exchange.

After step 6, Anthropic can bill the customer's organization for the requests that the back end makes for that customer.